**Q: How does Claude Science fit into GxP-regulated work?**

Claude Science is not a validated system. Organizations typically deploy it in research, analysis, and draft-support roles, and a qualified scientist or reviewer approves every output before it enters a validated record, a regulatory submission, or a publication.

To support that review, every Claude Science artifact carries four layers of provenance: description, code, conversation, and environment snapshot. Together they record how each result was produced. Anthropic advises pairing the deployment with your own CSV/CSA (computer system validation / computer software assurance) assessment of the surrounding process, and the Anthropic account team can share how other sponsors and research organizations have approached this.